**Worked example: finding your place midway through the advanced MCP course**

Priya is taking "Model Context Protocol: Advanced Topics" on Claude Academy (academy.claude.com), a course about the Model Context Protocol (MCP) open standard. She has just finished the lesson called "Roots" and wants to know what comes next, how long it takes, and how much of the course is left.

**What is next?** The lesson after "Roots" is "Roots walkthrough". Claude Academy labels it lesson 6 of 11 and lists it at 15 minutes, so Priya sets aside a quarter of an hour for it.

**How many lessons remain after that?** The course contains 11 lessons, so finishing number 6 leaves 11 − 6 = 5. The next one is "JSON message types".

**Where does this fall in the outline?** Three sections make up the course: "Core MCP features", "Transports and communication", and "Assessment and next steps". "Roots walkthrough" is the last lesson of the first section, and "JSON message types" begins the second. Completing the walkthrough therefore moves Priya from the core features into the material on transports and communication.

**How does the course end?** Its last section is "Assessment and next steps". There Priya will find a quiz titled "Assessment on MCP concepts", along with the completion badge for the course.

Her plan is 15 minutes for "Roots walkthrough" now, the five remaining lessons afterward, and then the quiz.